**Q: We have a few hundred stale Plugins to remove. How fast can I fire off deletes? And if I split the work across jobs, does each job get its own allowance?**

The ceiling is 60 requests per minute, and it is counted per organization, so splitting the work across jobs does not raise it. The Delete Plugin endpoint of the Claude Plugins API (`DELETE /v1/organizations/plugins/{plugin_id}`, Claude Enterprise organizations only) doesn't have that allowance to itself either. All Plugins API requests that create, change, or delete something draw on the same 60 per minute.

For example, if another job in your organization makes 20 requests that create or change something in a given minute, 40 remain for your deletions. Three hundred deletes need at least five minutes even with no other write traffic.